A neurologist running a mid-sized stroke-prevention trial cares about a serious complication that she expects only a handful of participants will have. Too few cases will occur to show a difference, yet she does not want to drop it.

The Tertiary/Exploratory tier of the NIH/FDA clinical protocol template, part of the anthropics/healthcare clinical-trial-protocol skill, is meant for this. Tertiary/exploratory objectives serve as a basis for explaining or supporting findings of the primary analyses and for suggesting further hypotheses for later research.

The template says exploratory endpoints should be specified. They may include clinically important events expected to occur too infrequently to show a treatment effect, or endpoints that for other reasons are thought less likely to show an effect but are included to explore new hypotheses. She lists the rare complication in that row and briefly states why she chose it.